**Once I name our collector in a Claude apps gateway policy, do I have to set the other OTEL variables too?**

That depends on whether the gateway pushes the telemetry variables, which it does when both `telemetry.forward_to` and `listen.public_url` are set.

If it pushes them, enablement, selectors, and protocol are covered, and your `OTEL_EXPORTER_OTLP_ENDPOINT` overrides the pushed `<public_url>` value. Set an `OTEL_*_EXPORTER` selector to `otlp` yourself only for a signal that no `forward_to` destination enables.

If it doesn't, add these to the policy's same `env` block: `CLAUDE_CODE_ENABLE_TELEMETRY=1`, the selectors (`OTEL_METRICS_EXPORTER`, `OTEL_LOGS_EXPORTER`, `OTEL_TRACES_EXPORTER`), and `OTEL_EXPORTER_OTLP_PROTOCOL=http/protobuf`. Direct export needs Claude Code v2.1.265 or later on each developer's machine.